Suppose a product engineer at a software company is curious how an established app wired a language model into the internal data that makes it distinctive, and through what kind of arrangement with the model's maker. Asana offers a documented case. According to Anthropic's customer story, Asana integrated Claude into its proprietary Work Graph® data model, and it did so through collaboration in Anthropic's Early Access Programs. The Work Graph is Asana's data model of work-related relationships, context and information across an entire organization. The story says that combining Claude's capabilities with the Work Graph's understanding of organizational relationships and processes lets Asana create a platform that enhances team collaboration.